Before removing a Claude Tag channel with Terraform, check whether Claude is on in it. Set `include_inherited = true` on the channel's data source, so that it reports values after inheritance instead of stored ones, and read `settings.enabled`. If Claude is on, apply `enabled = false` first. Skipping that step makes the beta Claude Tag API (Claude Enterprise organizations only) refuse the removal with the error code `slack_channel_enabled`.